On her second day at a new job, a junior engineer has been given access to a dozen codebases that she has never seen. She needs to learn how each one is laid out and what has changed in it recently, and she isn't yet sure which ones matter for her first assignment.

For this kind of orientation she can use the GitHub plugin for Claude Code. It lets a user search repositories, and it lets them browse code, analyze commits and understand project structure. That browsing and analysis covers all the repositories that the user has access to, so she isn't limited to one project. The plugin reaches GitHub through the official GitHub MCP server. She connects her GitHub account first and then asks Claude Code about the repositories in ordinary language.